# Troubleshooting: MCP tunnel proxy upstream problems

These entries cover the proxy for MCP tunnels on Claude Platform (research preview). An "upstream" is an MCP server that the proxy forwards requests to, listed as a value in the `routes` map. Inspect `/etc/mcp-gateway/config.yaml` if you deploy with Compose. With Helm, inspect the rendered ConfigMap and make changes in `gateway.config.*`, which populates it.

**Config load fails with `invalid upstream (must be scheme://host:port)`.** A route value that contains a path is rejected with this error. The only accepted shape is `scheme://host:port`, and the port cannot be omitted.

```yaml
routes:
  wiki: "http://10.0.0.12:8080/mcp"   # rejected: has a path
  docs: "http://10.0.0.13:8080"       # accepted
```

If the upstream serves at a path such as `/mcp`, that path belongs in the incoming request. The proxy chooses a route from the hostname alone, then hands the request path and query string to the upstream MCP server exactly as received.

**An `https://` upstream's certificate cannot be validated.** Check the two trust settings. `upstream.tls.ca_file` points to a CA bundle for validating upstream TLS and has no default value. `upstream.tls.include_system_cas` adds trust in the system CA bundle and defaults to `false`. With neither set, the proxy has no trust anchor for the upstream certificate, so set at least one.

**The proxy does not connect to an upstream address.** Compare the address with `upstream.allowed_ips`, the IPv4 CIDR ranges or single addresses that the proxy may reach. The default covers the RFC1918 private ranges, so add the upstream's address or range if it lies outside them. The alternative, `upstream.disable_ip_validation`, switches the check off completely and defaults to `false`. The two fields are mutually exclusive, so a configuration uses one or the other.